**Q: Can I override the proxy that Claude Desktop hands to Claude Code sessions? Where, and from which version?**

You can, in Claude Desktop on 3P version 1.44121.1 or later. Set `HTTPS_PROXY`, `HTTP_PROXY` or `NO_PROXY` in the `env` block of Claude Code managed settings on the device, meaning either a `managed-settings.json` file or an OS-level Claude Code policy.

The values apply to the agent, the Claude Code engine that runs sessions in both the Claude tab and the Code tab, and they take precedence over what the app would have supplied. Precedence works per variable. In a device's first managed settings, include `parentSettingsBehavior` too, because without it the settings can replace Claude Desktop's policy, including the sandbox.